**`thread_unsupported_request` and its `unsupported` array**

`thread_unsupported_request` is the 400 code for most, though not all, requests that message threads (beta, Claude Messages API) don't support. When `error.details.unsupported` is present, it is an array naming the cause:

```json
"details": {
  "error_code": "thread_unsupported_request",
  "unsupported": ["cache_control"]
}
```

Only one cause is named even if the request meets several conditions. Remove the named feature, or send the full conversation without `thread`.